# Questions and answers: where Claude model savings come from

The measurements below are Anthropic's, taken on 478 SWE-bench Pro coding problems and priced the way a Claude Platform customer is billed. Cost per solved task means total spend divided by tasks solved.

**Can an upgrade save money without raising the score?**
Yes. At shipped defaults, Claude Opus 4.7 and Claude Opus 4.8 solved an equal share of the problems, and Opus 4.8 did it at 14% less per solved task.

**Which price matters in the more recent upgrades?**
Cache reads stand out. With prompt caching, repeated prompt content is billed as a cache read instead of at the input price. Claude Opus 5.5 is priced below Claude Opus 5 on tokens, with the steepest cut on cache reads. In the frontier tier, most of the saving measured for Claude Fable 5.1 came from its cheaper cache reads.

**How much does the cache-read price change the value of caching?**
Claude Sonnet 5.5 shows the effect. Anthropic re-priced its runs as if every input token paid the input price, leaving output unchanged. With cache reads at $0.10 USD per million tokens, the uncached cost was 3.1 times the metered cost at `high` effort and 2.4 times at `medium`. Under the $0.20 USD launch price, the multiple at `high` was 2.8. Effort is the setting that trades cost for intelligence within one model.

**Do Claude Opus 5.5's lower prices make it as cheap as Claude Sonnet 5.5?**
Not at default settings. Opus 5.5 at its default, `medium`, cost about twice as much as Sonnet 5.5 at its default, `high`. For that money it solved about 5 percentage points more tasks, doing slightly more work on each.

**Do these scores match public rankings?**
No. The subset was selected for Anthropic's evaluation harness, and its scores are not comparable to the public leaderboard.